The beta feature called add, remove, or turn off tools lets a Claude API developer introduce a tool through a message. It matters on models that run the prefix check, where a request that edits the `tools` parameter partway through a conversation can get a 400 error. On those models, adding the tool in a message takes the place of changing `tools`, provided the platform in use supports sending such changes in `messages`.